**Cutting token use and repeated work with Skills**

To avoid loading the same skill again, a developer can use container IDs to reuse what is already loaded. When many files need handling, they can be processed together in one conversation, and a complex workflow can draw on several skills combined. Token usage stays lower when Skills load in stages. The Claude Skills Cookbook lists these four practices as cache reuse, batch operations, skill composition and progressive disclosure.